**I'm new to plugins. What does Claude's Marketing plugin include, and is there anything in it for competitor research?**

The Marketing plugin, which you can add for work in Claude Cowork, is a set of skills for drafting content, planning campaigns, holding brand voice and reporting on performance. The skill you want for competitor research is `/competitive-brief`. It is already structured to read a competitor's public materials against your positioning and write the comparison brief, so it works as a starting point. Another skill in the same plugin is `/campaign-plan`, which takes a goal and drafts the campaign brief from it. If an admin manages plugins and Marketing isn't available to you yet, a plain prompt can build the comparison instead.